To keep conversation history small, the developer of a warehouse inventory bot wrote a cleanup step. Before returning a stock lookup result to Claude, it strips the reasoning out of the assistant's previous message and keeps only the tool call. Since then, responses have carried no thinking block, and every request still succeeds.

The bot uses extended thinking (thinking type `"enabled"` with a fixed `budget_tokens` budget) on the Claude API. During a tool loop, the assistant turn is still in progress, and the API expects it to begin with a thinking block. When it doesn't, the request is served with thinking off and no error appears.

The repair is to send the assistant turn back whole, starting with its thinking block. For this bot, the cleanup step has to leave the turn in progress untouched.